**What the Litigation Legal plugin covers**

Litigation Legal is one of twelve practice-area plugins for legal teams, used with Claude Cowork. On the management side, it handles the litigation portfolio: matters, deadlines, holds, demands and outside counsel. On the production side, it does claim charts (patent and civil), chronologies, depo prep, privilege logs and brief drafting. The plugin adapts to the way the user litigates, whether in-house, at a firm or solo.